The Interview Stage Map is the second part of the interview guide recommended by the job-post-builder skill in Anthropic's small-business plugin. It is a simple table that shows who interviews the candidate at each stage and which competency, such as communication or collaboration, that stage assesses. The map keeps interviewers from asking the same questions and lets them compare notes on different dimensions of the candidate.